An IP allowlist, a single sign-on requirement, or a Conditional Access policy in Microsoft Entra ID can each stop Claude at a GitHub organization. Claude Code identifies which one applies. The Entra ID case reads `Your GitHub organization's identity provider (Microsoft Entra ID) has a Conditional Access policy that is blocking Claude`. The sign-on case reads `Your GitHub organization requires single sign-on`, and the allowlist case reads `Your GitHub organization has an IP allowlist that is blocking Claude`.